Tom types a family's surname and asks for meeting prep, expecting the institution that holds their money to recognize the family as a unit. It can't, because a custodian (for example Schwab) knows accounts and their owners but not households. The `/pre-meeting` skill in Anthropic's Claude for Financial Advisors plugin therefore tells Claude to find the household's accounts first. It does so by following the plugin's rule file `partials/rules/account-only-systems.md`, which the skill references as:

```
@${CLAUDE_PLUGIN_ROOT}/partials/rules/account-only-systems.md
```

The custodian read then goes out with the accounts the advisor confirmed. For Tom, this means the request to the custodian is built on his confirmed list of the family's accounts, since the custodian has no household record to search.